`tool_use` blocks carry the actions that Claude Opus 5.6 requests during computer use, and with the `computer_toolset_20260801` toolset a turn can contain more than one of them. The model is able to send several actions at once. An agent loop, the application code that runs the actions and sends results back, therefore has to go through all of a turn's `tool_use` blocks and handle each one.